A platform lead at a travel company already creates and deletes access groups from Go, and assumes her sync tool can define roles the same way. She looks for a method to create a role and finds only two that read them.

The beta `RBACRoles` service in the Anthropic Go SDK has no create, update or delete method, unlike `RBACGroups`. It reads RBAC (role-based access control) roles. `client.Beta.Organization.RBACRoles.Get` takes a role ID string, sends GET /v1/organizations/rbac_roles/{rbac_role_id}, and returns a `*anthropic.BetaRBACRole`. `client.Beta.Organization.RBACRoles.List` sends GET /v1/organizations/rbac_roles and returns a `*pagination.PageCursor[anthropic.BetaRBACRole]`.

```go
// client: the SDK client; ctx: a context.Context
// query: anthropic.BetaOrganizationRBACRoleListParams
page, err := client.Beta.Organization.RBACRoles.List(ctx, query)

// rbacRoleID: string
role, err := client.Beta.Organization.RBACRoles.Get(ctx, rbacRoleID)
```

Her tool can look roles up through this service but cannot change them with it.